A product manager at a furniture retailer is preparing a budget request, and her director asks whether AI tools that write code are still a lab toy or something that companies rely on. She wants a dated statement to point to.

The foreword of Anthropic's 2026 Agentic Coding Trends Report, titled "From assistance to collaboration," gives one. It says that in 2025, coding agents (AI systems that carry out programming work) moved "from experimental tools to production systems that ship real features to real customers." The foreword supports this with what engineering teams discovered that year: AI could handle entire implementation workflows, from writing tests to debugging failures.

In her request she can cite the shift as Anthropic's account of 2025, placing the move from experiment to production in that year.